**Q: Our desktop automation declares `computer_20251124` and works on Claude Fable 5.1. It runs through both the Claude API and Amazon Bedrock. What happens on Claude Fable 5.2?**

A: The two paths diverge. On every platform except Amazon Bedrock, a Claude Fable 5.2 request that declares the earlier `computer_20251124` computer use tool returns a 400 `invalid_request_error`, so your Claude API path breaks. The same applies to Claude Mythos 5.2. Both models support computer use through the `computer_toolset_20260801` toolset, which Claude Fable 5.1 also accepts, and that toolset is the migration target. Amazon Bedrock still takes the earlier tool on both models. With the InvokeModel API, put the beta name in the request body's `anthropic_beta` array:

```json
"anthropic_beta": ["computer-use-2025-11-24"]
```